An engineer at an event ticketing company is writing his own HTTP client for a seating-questions agent that a teammate configured in the Claude Console. He has the endpoints, `/v1/agents`, `/v1/sessions` and `/v1/environments`, and he wants to know whether requests need anything special before he wires them up.

They do. Claude Managed Agents is in beta on the Claude API and on Claude Platform on AWS, and it requires this beta header value:

```
managed-agents-2026-04-01
```

Beta headers give access to experimental features and new model capabilities before they become part of the standard API. Since Managed Agents is at that stage, his client has to send `managed-agents-2026-04-01` with its Managed Agents requests. He stores the string exactly, date included, as a constant in the client's shared request code.